Managing databases, authentication and storage through Claude is the job of the Supabase plugin in the Claude Marketplace. To send a message, create a canvas or fetch Slack data, a team adds the marketplace's Slack plugin instead. Connecting a workspace so as to search, update and power workflows across tools is what the Notion plugin offers.